**So is the top level of agent logging basically about seeing things live, instead of digging through records afterward?**

Yes. Advanced-tier action logging in Anthropic's guide "Zero Trust for AI agents" is real-time streaming to a SIEM, meaning centralized security monitoring, with correlation capabilities. Logs flow to that monitoring as they are produced, agent activity is correlated with other security events, and suspicious patterns trigger alerts in real time. The guide says this visibility and correlation let an organization understand what is happening currently and identify trends, in addition to knowing what has already happened. The tiers are cumulative, so this builds on the immutable audit trails of the Enterprise tier.